A retailer's staff have used an inventory-forecasting helper for months, and it runs in its own Claude Platform workspace, separate from the Default Workspace. The admin has already added the company's bucket and now wants the existing workspace to use it without rebuilding anything.

Enterprise Frontier Safeguards (EFS, in beta) can be turned on for an existing workspace in the Claude Console. An Organization Admin follows this order:

1. Open the Data retention page (platform.claude.com/data-controls/retention).
2. At the top, switch from **Organization** to the workspace.
3. Select the **Enterprise Frontier Safeguards** card before anything else.
4. Select the storage.
5. Select the company's own encryption key, if one is wanted.
6. Save.

For a brand-new workspace, the same card, storage and key are chosen during creation on the Workspaces page at platform.claude.com/settings/workspaces.